To learn whether a federation rule managed by the Anthropic Terraform provider (`anthropics/anthropic`) has been switched on in a further workspace by someone working outside Terraform, you need a check that runs before the next `terraform apply`, since the change is visible only while no apply has followed it. The command that reports it is `terraform plan -refresh-only`. Schedule it at the same times as your regular `terraform plan`.